**Q: A Smart Report we'd archived is back in the list. I thought only admins could restore those, so how do I find out what happened?**

Admins aren't the only ones. An archived Smart Report (an aggregate analysis of organization usage) can be restored by an organization admin or by the delegate who ran it. A delegate is a member the organization allowed to run reports on a limited scope.

Claude's Compliance API records the restore as `claude_insights_report_unarchived` in `GET /v1/compliance/activities`. That activity means that the report returned to the organization's default report list. Match its `report_id`, a value like "insr_01HX...", to the report that reappeared, and check the activity's `actor` for who performed the action.